**Q: I assume `/analyze-bond-rv` is where the LSEG Financial Analytics Plugin handles futures basis and implied repo. Correct?**

No, `/analyze-bond-rv` is for bond relative value. Bond futures basis has its own command, `/analyze-bond-basis`, which analyzes the basis with CTD (cheapest-to-deliver) identification and the implied repo rate. The plugin's `bond-futures-basis` skill holds the domain knowledge on this subject: CTD mechanics, basis calculation, implied repo and delivery options. Both commands belong to the partner-built LSEG plugin in Anthropic's anthropics/financial-services repository.